**The probe printed a warning that a conversation's maximum replayed-thinking count is zero. There were no breaks, so can I ignore it?**

No, that warning undercuts the result. The Claude API's preserved-thinking check (on models such as Claude Mythos 5.2) works by comparing each replayed `thinking` block's `signature` against the conversation you send. A test slice, meaning your set of captured conversations, that never sends a thinking block back gives the check nothing to compare. It earns a perfect score and proves nothing about your harness. `drop_block_probe.py` raises this warning for exactly that case. Make the replayed-thinking count the first number you read on every run, and suspect the slice before you credit the harness.